The code execution tool on the Claude API is free when it is used with web search or web fetch. The condition is that the request includes `web_search_20260209` (or later) or `web_fetch_20260209` (or later). In that case, code execution tool calls carry no additional charge, and the standard input and output token costs are all that they incur. Without either tool, code execution is billed by execution time.